**How to check a Claude model's features in Python**

The Claude Models API describes each model's feature support in a field called `capabilities`. These steps read it safely with the Anthropic Python SDK.

1. Fetch the model with `client.models.retrieve`, passing its ID.
2. Confirm that `capabilities` is present. The field is either a typed object or `None`, so an unguarded lookup can fail. An assignment expression handles the guard in one line.
3. Follow the attribute path down to the feature and read `.supported` at the leaf.

```python
m = client.models.retrieve("claude-opus-4-8")

if caps := m.capabilities:
    vision = caps.image_input.supported
    adaptive = caps.thinking.types.adaptive.supported
    structured = caps.structured_outputs.supported
    context_mgmt = caps.context_management.supported
    effort_max = caps.effort.max.supported
```

Vision appears under the name `image_input`. Adaptive thinking sits deeper, because thinking is broken out by type under `thinking.types`. Structured outputs and context management each have a `supported` flag one level below their name.

Effort is reported at two depths. `capabilities.effort.supported` says whether the model supports effort at all, and each level has its own entry. `capabilities.effort.max.supported` covers the `max` level, and `low`, `medium` and `high` follow the same shape. Code that intends to use one particular level should read that level's flag.

Use dots throughout. All fields on the Python model object are typed attributes, `capabilities` among them, and bracket access raises `TypeError`. Individual entries may also be empty: `context_management.compact_20260112` is one that can be `None`, so test it before reading anything beneath it.